An online bookstore wants Claude to query its private inventory server. The developer deployed a Claude Platform MCP tunnel (research preview) with the Anthropic Helm chart, then put the tunnel URL in a Messages API request. The end-to-end test failed, and she has to decide where to look first.

The pod logs are the first check. The chart installs the tunnel stack as a single Deployment, and two containers have logs to read: `mcp-proxy`, the proxy, and `cloudflared`, which connects out to the tunnel edge. For a release named `mcp-tunnel` in the `mcp-tunnel` namespace, the command is the same apart from the `-c` container flag:

```bash
kubectl -n mcp-tunnel logs deploy/mcp-tunnel -c mcp-proxy
kubectl -n mcp-tunnel logs deploy/mcp-tunnel -c cloudflared
```

The same two commands apply when the failed test was a Managed Agent session.